A board-level presentation, with clear sections and data-driven insights, is the format that Claude is told to use for strategic briefs in the claude-cookbooks chief of staff agent, Anthropic's Claude Agent SDK example. Five headings give the brief its structure:

```markdown
## Executive Summary
## Financial Analysis (via financial-analyst)
## Talent Perspective (via recruiter)
## Strategic Recommendation
## Alternative Options
```

Both the five-part outline and the formatting instruction belong to the prompt of the `strategic-brief` slash command.